In Anthropic's Code Modernization Playbook, weeks 1-2 of the example modernization timeline focus on identifying a low-risk, high-visibility legacy system that can demonstrate value and build organizational confidence. Suggested targets include batch reporting modules, standalone calculation engines and peripheral integration services. The system should be complex enough to showcase AI capabilities but isolated enough that issues won't impact core operations. Teams also conduct what the playbook calls "code archaeology," which means analyzing program flows, mapping data dependencies and documenting business rules embedded in legacy subroutines.